**Someone pastes a huge log file into a Claude-powered app**

A troubleshooting assistant built on the Claude API might receive two lines from one user and an enormous server log from the next. Forwarding both unchecked means paying for whatever arrives. To protect spend, the app measures each submission as it comes in, then cuts down, summarizes, or sends to the Files API anything too large. The measuring step is a call to the token-counting endpoint, which in this role is known as an ingestion gate for unbounded input.